**What the `custom_id` field solves in Claude batch output**

The `custom_id` string you assign to each request in a Message Batch comes back on that request's result. It matters because the Claude Message Batches API, which processes many Messages requests asynchronously, can return results in any order. The second request's result may appear ahead of the first, so position tells you nothing about which input produced which output. This Python SDK snippet indexes results by `custom_id`:

```python
import anthropic

client = anthropic.Anthropic()

by_id = {}
for result in client.messages.batches.results("msgbatch_01HkcTjaV5uDC8jWR4ZsDV8d"):
    by_id[result.custom_id] = result.result
```